Tomás shipped a Windows app that shows participants' video from a Zoom session, and now he is porting it to Ubuntu for a client. He searches the Linux library for the drawing feature he relied on before and cannot find it.

The video-sdk/linux skill in the Zoom plugin for Claude explains why: the Zoom Video SDK for Linux has no Canvas API, unlike the Windows and macOS SDKs. The skill marks this as critical. On Linux, the Raw Data Pipe is the only rendering option. It delivers raw video frames in the YUV420 format, and the developer must implement the rendering.

For Tomás, the port means receiving YUV420 frames through the Raw Data Pipe and drawing them in his own code. The skill points to its "Raw Data vs Canvas" concept page and its "Raw Video Capture" example, which covers capturing and processing YUV420 frames.